`code_execution.supported` and `server_tools.code_execution.supported` are separate checks in the Claude Models API. The `server_tools` flag says whether a model accepts the code execution tool. The top-level `code_execution` capability says whether code that Claude runs in that tool can call the other tools in the request, as in programmatic tool calling. Claude Haiku 4.5 shows that they can differ:

```
server_tools.code_execution.supported   true
code_execution.supported                false
```